**Q: Our LinkedIn posts and our proposals need to feel pretty different from each other. How does the Brand Voice plugin decide on tone for each piece?**

In Tribe AI's Brand Voice plugin, the brand-voice-enforcement skill sets tone from the tone-by-context matrix in your brand guidelines, adapting it to content type and audience. Three dimensions get set. Formality covers how formal or casual the piece should be. Energy covers how much urgency or enthusiasm it carries. Technical depth covers how detailed or accessible it is. These settings flex from piece to piece, while the brand's voice, its personality, stays constant.